**Using your own summarization prompt in a compaction request**

A compaction request on beta `POST /v1/messages` summarizes the conversation with a default prompt supplied by the server. To substitute your own prompt for one request, write up to 16384 characters in the `instructions` field of `compaction`. Your text takes the default's place rather than adding to it. Blank input, whether empty or only whitespace, is treated as if the field were missing.

```json
{
  "compaction": {
    "type": "summarize",
    "instructions": "List the files changed and remaining tasks."
  }
}
```